**Q: We've run value-creation programs for years, and my instinct is that our portfolio companies should buy AI tools rather than build them. Is that also the stance of the ai-readiness skill in Anthropic's private-equity plugin?**

Yes. The ai-readiness skill, which ships in the private-equity plugin of Anthropic's financial-services GitHub repository and ranks AI opportunities across a portfolio, states the principle as "Off-the-shelf first." It directs Claude to favor tools that a portfolio company can buy and deploy. The reasoning it gives is tied to a condition: for companies without engineering depth, custom builds are slow, expensive and fragile. During its per-company scan, the skill also has Claude note for each opportunity whether it can be bought off the shelf or needs a light build.